**Our Managed Agents job involves very different subtasks, like reviewing code and writing tests. One general-purpose worker, or something else?**

Give each skill its own specialist. In a Claude Managed Agents (beta) multiagent session, sub-tasks that call for different skills each get a dedicated agent with its own model, a narrow `system` prompt and only the tools it needs. A reviewer might have just `read`, `glob` and `grep`, while a test writer has the toolset enabled with `web_fetch` and `web_search` turned off.

Create each specialist with `client.beta.agents.create(...)` in the Python SDK. Then add their IDs to the coordinator's roster, the `predefined_agents` list under `subagents` in its `multiagent` block, next to `{"type": "self"}`, the entry that stands for copies of the coordinator.